Dream jobs in Claude Managed Agents run asynchronously and take two inputs. The first is a memory store that already exists, which Claude verifies, deduplicates and reorganizes. The second is a set of sessions, from 1 to 100 of them, whose past transcripts Claude mines for patterns and insights that it folds into the output. Dreams are in research preview on the Claude API.